A developer scripting ad production has one photo of a person and two of a product, and needs a way to tell the image model which is which.

In the QuickDesign CLI, Nano Banana 2 takes up to about 5 references through a repeatable `--reference-image` flag and labels them in submission order as `@Image1`, `@Image2` and so on. The QuickDesign skill in the `quickdesign` plugin (anthropics/claude-plugins-community) shows this shape:

```bash
quickdesign image generate \
  --model nano-banana-2 \
  --reference-image avatar.jpg \
  --reference-image product-side.jpg \
  --reference-image product-top.jpg \
  --aspect-ratio 9:16 --resolution 2K \
  -p "@Image1 holds a product matching @Image2 exactly. Replicate the stitching / lacing / sole color visible in @Image3. ..." \
  -o ./edit.png --wait
```

Here `avatar.jpg` becomes `@Image1` and `product-top.jpg` becomes `@Image3`. Nano Banana 2 also accepts plain wording like "the first image / second image". The skill says to stick with `@Image1` for consistency across the pipeline, since Seedance R2V (reference-to-video) shares that syntax.